**Omitted or `"fast"` `speed` in client-side fallback entries**

In client-side fallback, the Claude SDK's refusal fallback middleware resends a refused request to another model. For a fast mode request, an entry that leaves `speed` out retries at `"fast"`. On a model with no fast mode, that retry returns a 400 error. If it gets a 429 or 529 error instead, the middleware sends it once more without `speed`. An entry that sets `"fast"` itself stays fast only.